**When there is nothing to install, only an address**

Darnell's logistics company subscribes to a shipment-tracking service that offers agent tools in the cloud. He went looking for a package to launch from his Claude Agent SDK application and found only a web address.

An address is all he needs. For cloud-hosted MCP (Model Context Protocol) servers and remote APIs, the Claude Agent SDK uses the HTTP or SSE transport. Darnell passes the server's `url` along with a `type`: `"sse"` for an SSE server, or `"http"` for the streamable HTTP transport. The service's documentation shows which one it supports. In TypeScript, the streamable HTTP form looks like this:

```typescript
const options = {
  mcpServers: {
    "remote-api": {
      type: "http",
      url: "https://api.example.com/mcp"
    }
  },
  allowedTools: ["mcp__remote-api__*"]
};
```

If the service turns out to be an SSE server, he sets `type: "sse"` and supplies that server's URL.